**Are Claude cache reads always a tenth of the input price?**

*My cost spreadsheet hard-codes 0.1× for every prompt cache hit, whatever the model.*

That figure is wrong for several models, because the price of a cache read (input served from a cached prompt prefix) depends on the model. As a multiple of base input price:

| Models | Cache read price |
|---|---|
| Claude Fable 5.2, Claude Fable 5.1, Claude Mythos 5.2, Claude Mythos 5.1 | 0.025× |
| Claude Opus 5.6, Claude Opus 5.5, Claude Sonnet 5.6, Claude Sonnet 5.5 | 0.05× |
| Other models | 0.1× |

Make the multiplier a per-model column in your spreadsheet. The difference also affects strategy: at 0.025×, keeping an entry alive with extra reads is nearly free.